When a user asks for hotels in a place with an ambiguous name, such as "Springfield", the model must ask for clarification first and run the hotel search only afterward. Ambiguous location names are treated as an edge case that the model has to handle. This instruction is part of the listing for the Tripadvisor plugin for Claude.